A logistics platform has just removed a freight customer's eligibility mark for Enterprise Frontier Safeguards (EFS) on Claude Platform. The developer wants the offboarding job to confirm that the change took hold before it closes the ticket.

The check is to retrieve the customer's user profile and read `programs.efs`, spelled `Programs.Efs` in the C# and Go SDKs. The field usually becomes `null` within seconds. That empty value appears as `None` in Python and Rust, `nil` in Ruby, and `Optional.empty()` in Java.

Ten minutes is the threshold for escalation. If the field still has a value after 10 minutes, some features might still be in effect, and the platform should contact its Anthropic account team. One known exception is a customer whose own application Anthropic also approved, where the field can keep or regain its value.